Someone new to a language-learning app's backend is tidying configuration and finds the string `managed-agents-2026-04-01` beside the settings for the agent that builds vocabulary decks. It looks like a leftover date stamp, and she is about to remove it.

The string should stay, because it is a beta header on Claude Platform. Beta headers give access to experimental features and new model capabilities before those become part of the standard API.

This particular header belongs to Claude Managed Agents. The app's agent runs in a cloud sandbox, an isolated Linux container configured by a `type: cloud` environment. Cloud sandboxes are in beta on every supported model, across the Claude API, Claude Platform on AWS, and Claude Models on Google Cloud (Anthropic managed), and `managed-agents-2026-04-01` is the beta header that they require.